**Q: Several of our teams depend on beta and research preview features in Claude Enterprise. Will those keep working once we bring our own key?**

Not necessarily. Beta and research preview features might not be covered by customer-managed encryption keys (CMEK), and they can break in a CMEK organization.

Anthropic documents a list of features that turn off or change under CMEK on Claude Enterprise, such as Claude Code on the web and Claude in Slack. That list is not exhaustive, so a feature's absence from it doesn't guarantee that the feature works. Go through the list with your team before you set up CMEK, and include the people who rely on those preview features.